# Compaction and outcome evaluation spans from the Claude API

OpenTelemetry traces from the Claude API include two spans of kind `INTERNAL` that record work the API does itself: `anthropic.compaction` and `anthropic.session.outcome_evaluation`.

## `anthropic.compaction`

When the API compacts the context, it emits this span, both for Messages API requests and for Managed Agents sessions. The span sits under the request or turn in which the compaction happens, which is `anthropic.messages.create` or `anthropic.session.turn`. Each model request that the compaction makes becomes an `anthropic.model_request` child, and those children hold the compaction's model and token usage. The `error.type` attribute exists only on spans for Messages API requests, where it records the API request's error type if the request failed during the compaction.

## `anthropic.session.outcome_evaluation`

The API emits this span for Managed Agents sessions, and it has no children. It describes an iteration that evaluates an outcome. Its parent is the `anthropic.session.turn` span for the turn that started the iteration, even if that turn ends before the iteration does.

| Attribute | Type | Meaning |
| --- | --- | --- |
| `anthropic.session.outcome.id` | `string` | The outcome that the iteration evaluates |
| `anthropic.session.outcome_evaluation.result` | `string` | `satisfied`, `needs_revision`, `max_iterations_reached`, `failed`, or `interrupted` |
| `anthropic.session.outcome_evaluation.iteration` | `int` | The iteration number |
| `anthropic.session.outcome_evaluation.explanation` | `string` | The grader's explanation as plain text (a Content attribute) |

The four `gen_ai.usage.*` token usage attributes are on the evaluation span itself. Its status is unset for `interrupted` and `OK` for every other result, `failed` included.